**Opus and Sonnet support for raw-schema structured outputs**

Structured outputs with a raw schema, where plain JSON in `output_config.format` sets the shape of Claude's response, work on these Opus and Sonnet models.

Opus: `claude-opus-5-6`, `claude-opus-5-5`, `claude-opus-5`, `claude-opus-4-8`, `claude-opus-4-7`, `claude-opus-4-6`, `claude-opus-4-5-20251101`.

Sonnet: `claude-sonnet-5-6`, `claude-sonnet-5-5`, `claude-sonnet-5`, `claude-sonnet-4-6`.

Several Haiku, Fable and Mythos models are supported in addition.